# Reply from the platform team: your tunnel rule, its scope, and the missing login

Hi Dana,

You raised three things after setting up Workload Identity Federation for your Claude API project. As a reminder, federation lets a workload swap a JWT from our identity provider for a short-lived Anthropic token, under a federation rule that names a service account and an OAuth scope.

**"The rule shows `workspace:manage_tunnels` and I never chose it."** That is expected. You created the rule from the MCP tunnels create-tunnel modal, and some products lock the scope on rules created from their flow. This modal creates rules scoped to `workspace:manage_tunnels`. The general default for a federation rule is `workspace:developer`, which carries the same access as a workspace API key. If your application needs that access, we can add another rule on the same issuer.

**"I can't find the password for the `svac_...` account."** It has none. A service account is a named, non-human identity at the organization level, without an email address, a password, or a Console login. It is the principal that a federated token or a service account key acts as. The workspace API key you used before was itself the credential, whereas this account holds credentials. That difference helps us audit which workloads acted as which account.

**"The exchange fails in the Research workspace."** Living at the organization level does not give an account every workspace. Service accounts are members of the default workspace from the start, and any other workspace needs an explicit membership. Without it, the exchange for a token in that workspace fails. I have added your account to Research. The same membership requirement applies if you later use a service account key scoped to the organization.

Best,
Marco